**Is Anthropic still reviewing our cases?**

A language-tutoring app's release script attached the company's own bucket to a workspace twenty minutes ago, and Priya wants to know whether Anthropic's reviewers are already out of the loop. A successful response doesn't settle that question.

Her workspace uses customer-owned storage, part of Enterprise Frontier Safeguards (EFS, in beta) on Claude Platform. Her Admin API request set `inference_data_privacy.human_review` to type `disabled`, which is needed because an attach alone doesn't turn Anthropic Human Review off. The switch can take up to 2 hours.

The place to check is the Claude Console. Priya opens the Workspaces page, opens the workspace's side panel, and looks at **Case review by**. Anthropic Human Review is off when it reads **My organization**. If it reads anything else, she contacts her Anthropic account team before sending real traffic.